**The sequence of a brand discovery search**

To maximize coverage, the discover-brand skill in Tribe AI's Brand Voice plugin for Claude Cowork sets out nine platform searches in order.

1. **Notion AI Search** comes first. Federation, meaning that one search also returns results from connected sources, gives it the broadest coverage.
2. **Confluence** follows, for enterprise documentation.
3. **Google Drive** is checked for official brand documents.
4. **Box** is checked for cloud-stored brand documents.
5. **SharePoint/OneDrive** is searched for enterprise files.
6. **Slack** is searched for brand discussions and decisions. The #brand and #marketing channels come first as the most likely homes of brand discussion. Pinned messages often carry guidelines and decisions, and threads give context on the brand's evolution.
7. **Gong** supplies conversational brand patterns.
8. **Granola** supplies meeting transcripts and notes.
9. **Figma** is reviewed last. Visual brand elements inform voice and tone indirectly, so files are sought with "brand design system", "design tokens", "brand kit", "style guide" and "component library".

One document can surface at more than one of these stops, and three habits control the duplication. Claude tracks source URLs so that the same document is detected across platforms. If identical content sits on several platforms, the most recently updated version is preferred. Claude also notes whenever Notion's federation returns results from another platform, which avoids double-searching. A Google Drive file that already appeared in step 1, for instance, should be recognized as the same document if it turns up again in step 3.